Fit, disclosure and timing of review are what a creator has to settle about AI: the places it belongs and does not belong, what gets disclosed to which people, and the point at which the decisions are looked at again. Answering those three questions anchors the personal AI use policy that learners write in the AI Fluency for Creative Work course on Claude Academy.